**Q: I've never seen HTTP 529 before. The Claude API says `overloaded_error`. Is that just another way of saying I blew through my rate limit?**

They're separate errors. On the Claude API, exceeding your own requests or tokens per minute produces a 429 `rate_limit_error`. A 529 `overloaded_error` means the API is temporarily overloaded, because demand is high or service capacity has been reached.

It is retryable: try again with exponential backoff, lengthening the wait after each failure. The Anthropic SDKs do this automatically for 5xx errors, with `max_retries=2` by default.

One platform exception is worth knowing. On Amazon Bedrock and Vertex AI, Claude Opus 5.6 and Claude Sonnet 5.6 also return a 529 when your organization uses up its share of JSON output schema compilation time.